How long can an unconfigured client wait before it reports a timeout? In the Anthropic TypeScript SDK, the clock restarts for every attempt at a Claude API request, and timeouts are among the failures that get retried. One initial attempt plus two retries, at 10 minutes each, adds up to 30 minutes plus the delays between attempts. The retry count comes from the `maxRetries` default of 2, the per-attempt limit comes from `timeout`, and the error thrown once the final attempt also runs out is `APIConnectionTimeoutError`.